# Ticket template: asking your certificate team for MCP tunnel certificates

Use this request when you deploy a Claude Enterprise MCP tunnel to Kubernetes with the "Your own server certificate" option, in which you issue the proxy's certificate and the certificate authority (CA) key stays out of the deployment.

**Tunnel domain:** copy it from the tunnel's page in claude.ai, for example `abc123.tunnel.anthropic.com`.

**Item 1: the CA.** First tell us whether a CA was already created for this option and is active on the tunnel. If so, send its `ca.crt` and don't make another. The tunnel holds CAs in just two places, and a new CA would use up one of them. With the existing CA we also skip adding a CA to the tunnel.

If there is none, create a self-signed root CA in your certificate system. It has to satisfy every CA certificate requirement for MCP tunnels. Deliver its certificate as `ca.crt`.

**Restriction on the CA.** Reserve it for this tunnel. A person who holds one of the tunnel's connect tokens, and who can obtain a certificate for the tunnel domain from this CA, is able to impersonate our proxy.

**Item 2: the server certificate.** We need this with a new or a reused CA. Issue `tls.crt` and `tls.key` directly from the root CA, in line with all the server certificate requirements. Name one of the following:

* the wildcard `*.abc123.tunnel.anthropic.com`
* the hostname of every route, such as `docs.abc123.tunnel.anthropic.com`

We check the certificate before deploying.

**Item 3: the expiry date.** Please state it in your reply. Under this option the deployment runs no setup component and has no job that renews the certificate, so we will request a renewal ourselves before it expires.